**Does one flag tell me what artifacts are able to do, like calling Claude, using connectors or taking screen recordings?**

No single flag covers that. The Anthropic Compliance API's effective organization settings, returned by `GET /v1/compliance/organizations/{organization_id}/settings`, report each capability separately.

Whether artifacts can use Claude is `ai_powered_artifacts_enabled`, labeled "AI-powered artifacts" for admins. Whether artifacts can use connectors is `artifact_connectors_enabled`, labeled "Enable artifact connectors". Recording falls under `artifact_motion_record_enabled`, labeled "Record in Motion", which tells whether members can record their screen, camera and microphone and add the recording to a Motion artifact, one of Anthropic's built-in artifact types.

All three are true/false settings. Look them up by name in the `settings` array, because the labels can change and can differ between organizations.